The openshell-policy quickstart in Anthropic's claude-quickstarts repository is a reference implementation, written to be read and adapted. It was tested only with OpenShell 0.1.2 and its Docker driver. Two parts were exercised by tests alone. One is the `claude` review mode, which the README says to treat as experimental. The other is the admission check of web tools, MCP servers and listed agents, whose tests ran against the SDK's types for the session's resolved agent.